Two colleagues at a pension fund have related problems. One must decide which of several bond issuers is the sounder borrower. The other already holds the positions and needs to watch how their risk could change under different conditions.

The Claude marketplace listing for Moody's Credit MCP describes a use for each of them. For the first colleague, the relevant use is credit analysis: accessing comprehensive credit risk data and research to assess creditworthiness and to compare risk across issuers and instruments. An issuer is the entity that borrows, and an instrument is a specific debt such as a bond.

For the second colleague, the relevant use is risk management, which the listing describes as monitoring credit risk through forward-looking measures and scenario analysis. Credit analysis thus centers on assessing and comparing, while risk management centers on monitoring.